Sofia is writing the turn loop for an interview-coaching app. Every request resends the growing conversation to Claude, and she wants a working model for one turn that also uses prompt caching.

The `chat()` method of `InstantCompactingChatSession`, in the Claude Cookbook recipe "Session memory compaction", shows the sequence with the Anthropic Python SDK. There, `client = anthropic.Anthropic()` and `MODEL = "claude-sonnet-4-6"`:

```python
self.messages.append({"role": "user", "content": user_message})
response = client.messages.create(
    model=MODEL,
    max_tokens=3500,
    system=self.system_message,
    messages=add_cache_control(self.messages),
)
assistant_message = response.content[0].text
self.messages.append({"role": "assistant", "content": assistant_message})
```

`add_cache_control` is a helper that the recipe defines itself. It places `cache_control` on the last user message and converts all messages to list format for consistency, because prompt caching works only when the message prefix structure is identical between requests. The reply text then joins the history as the assistant message.